**Q: My MCP server sometimes needs the user to fill in a form or open a URL. Will people actually see those requests in Claude Code cloud sessions?**

Yes, two releases added cards for them. Claude Code 2.1.316 (October 31, 2026) added a form card to cloud sessions, where the user can fill in or decline a form that an MCP (Model Context Protocol) server asks for. Before that, the request was canceled without the user seeing it. Version 2.1.317 (November 3, 2026) then added a link card to cloud sessions, where the user can open or decline a link that an MCP server asks them to visit, instead of the request going unseen. Both cards let the user decline, so your server should expect that answer.